**First suspect when a Kubernetes pod's federated exchange is refused**

Keys registered with Anthropic can differ from the keys a cluster signs its service account tokens with, and then the Workload Identity Federation (WIF) exchange for a Claude API access token fails. Among causes on the Kubernetes side, none is more common. The condition is called a JWKS key mismatch. If the federation issuer's JWKS mode is `inline`, the operator resolves it by fetching the current keys again and updating the issuer with them.

```bash
kubectl get --raw /openid/v1/jwks
```